**Confirming that Claude Code metrics reach the backend**

Testing a new OpenTelemetry metrics setup for Claude Code follows a fixed order. The environment variables, such as `CLAUDE_CODE_ENABLE_TELEMETRY` and `OTEL_METRICS_EXPORTER`, are exported first, and `claude` is launched afterward. Starting the session is enough to produce data, with no prompt required. The configuration is working if the backend then shows the metric named `claude_code.session.count`. If nothing arrives, start Claude Code with `claude --debug-file <path>` and read the log written to that path.